`autoUpdaterIdleRestartHours` is a configuration key for third-party (3P) deployments that Claude Desktop v18.57950.1 added on 2026-12-08. It sets how many hours a Claude window in front can hold back a downloaded update on an idle device. Claude shows a notification one minute before it restarts. If the key is unset, the hold lasts until the update force-installs.